# One request, followed event by event through a Managed Agents session

This walkthrough traces a single task through a Claude Managed Agents session (beta) without async tools, using the Python SDK. The agent has one custom tool, which is a tool that your own system runs.

**First, the request.** With the event stream already open, the client gives the agent work by sending a `user.message`:

```python
client.beta.sessions.events.send(
    session.id,
    events=[
        {
            "type": "user.message",
            "content": [
                {
                    "type": "text",
                    "text": "Analyze the performance of the sort function in utils.py",
                },
            ],
        },
    ],
)
```

In the session history, this event has a `processed_at` timestamp. It reads `None` in Python while the message is queued behind earlier events, and it is set when processing finishes.

**Second, the tool call.** The agent calls the custom tool, and the session emits `agent.custom_tool_use`. Other tool calls that wait for confirmation appear as `agent.tool_use` or `agent.mcp_tool_use`. The client reads `evaluated_permission`. A value of `ask` would require a `user.tool_confirmation` first, but this call is allowed.

**Third, the answer.** The client runs the tool and sends `user.custom_tool_result` immediately, with no need to wait for the session to go idle. This event type is processed on receipt, so its echo already carries a populated `processed_at`. The same holds for `user.define_outcome` and `user.tool_result`.

**Fourth, an idle event.** The session still emits `session.status_idle` with `stop_reason.type` equal to `requires_action` for this call. Its `stop_reason.event_ids` field is the list of calls waiting on the client. Having answered already, the client can ignore it. A second result would be accepted by the server and would change nothing.

**Last, work continues** once every blocking call is resolved.